Version matters when checking whether Claude's webpage and PDF retrieval qualifies for zero data retention (ZDR). Starting with `web_fetch_20260209`, which also takes in `web_fetch_20260309` and `web_fetch_20260318`, the versions use dynamic filtering, meaning code that Claude runs to discard irrelevant fetched content. For that reason they are ineligible by default for both EFS ZDR and Legacy ZDR, two forms of ZDR. The web fetch tool as a whole is still ZDR eligible, subject to restrictions on Covered Models.